**Authors, dates and YouTube details from fetched pages**

Who wrote a page and when, or which channel posted a YouTube video, are details that Claude Code started including in fetched content on January 5, 2027. A video's date, length and description came along with its channel. These additions were made in Claude Code 2.1.359 to the WebFetch tool.